**Does the DPA guidance apply to a Claude Free or Claude Pro user?**

A person on Claude Free or Claude Pro is using a consumer product, and Anthropic handles consumer products in separate material. An organization on Claude for Work or the Claude API is using a commercial product. Only the commercial group is the audience for Anthropic's explanation of how to view and accept the Data Processing Addendum (DPA), so checking the product category first shows whether that explanation is relevant.